**Cutting `vN/change.patch` against real paths**

The `vN/change.patch` file from round N of the `/claude-api hillclimb` loop (iterating on a Claude-powered app against a fixed eval) has to be cut against the user's real source paths. Scratch copies under `.claude/hillclimb/` are the wrong basis, because every hunk should read as an edit the user can apply directly to the repo. If the loop works on a temporary copy, the original file is the one to diff. Clicking a variant row in the Summary tab of the full report viewer opens the diff drawer, which renders this patch.